**Q: I wrote a Python function called `get_current_datetime` that returns the time, and it works when I test it. So Claude can call it now, yes? I'm building a chatbot on the Claude API.**

Not yet. Writing the tool function, the Python function that runs when Claude decides it needs extra information, is only the first step. Two more follow:

1. Write a JSON schema that describes the function to Claude.
2. Integrate the tool into your chat system.

The full order is function, then schema, then integration. Testing `get_current_datetime` directly in Python confirms that the first step works, so the JSON schema is your next task, and connecting the tool to your chatbot comes after that.